**Q: I've used Claude Code for ages, and `/effort high` always wrote `effortLevel` into my settings. Now I run it and that key doesn't change. Did it stop saving?**

It still saves, but to a different key. Before v2.1.251, `/effort` wrote `effortLevel`. Now, running `/effort low`, `medium`, `high`, or `xhigh` in an interactive session on your machine stores the level for the active model under `modelSettings`. When the same settings file has both, Claude Code uses the model's saved level, and `effortLevel` serves as the default for models without one. Some picks last for the current session only, such as those made in a session attached to a remote worker, and the message `/effort` prints tells you which happened.